**Q: My script changes a user's role in a Claude workspace and got a 400. I figured a 400 is just generic, so is there any point in reading the response body?**

Reading it is worthwhile, because this endpoint has a specific error code tied to that status. The Claude API's beta Update Workspace Member endpoint (POST `/v1/organizations/workspaces/{workspace_id}/members/{user_id}`) can fail with HTTP status 400 and the code `workspace_member_limit_exceeded`. You find that code in the response body at `error.details.error_code`. Have your script check that field for `workspace_member_limit_exceeded` when it receives a 400. The status alone won't confirm that this is your error, since Update Workspace Member can also return the general HTTP errors that any Claude API method can return.